**Why Claude Code won't hand plugin option values to a shell**

A shell treats `;`, backticks, and `$(...)` as code, so a configured plugin value holding any of them would run if it were pasted into a shell command. Claude Code v2.1.207 and later avoid this by not starting the affected plugin hook, monitor, or MCP `headersHelper` command at all. Having set no value yet makes no difference, since the template of the command is what gets checked. The trigger is a plugin option reference of the form `${user_config.KEY}`, and the resulting message says the component `references ${user_config.*}`.